Undoing a bad change requires an earlier state to return to, and testing two variants against each other requires both to exist at once. Claude Managed Agents (beta) provides these on a single persisted agent, where every update that alters the configuration becomes a new immutable version. An application that creates a brand-new agent for each run with `agents.create()` gives up rollback and A/B testing, because both rest on versioning of one reused agent.